**Q: Want Claude Code CLI to run notebook code in VS Code. What needs to be set up?**

Notebook execution goes through `mcp__ide__executeCode`, a tool on the local `ide` MCP server that the Claude Code VS Code extension runs and the CLI connects to. The tool needs three things:

1. An active notebook
2. A Python kernel
3. The Jupyter extension, `ms-toolsai.jupyter`

With those in place and the CLI connected to VS Code, the tool runs Python code in the active notebook's kernel. You confirm each run by choosing **Execute** in a VS Code Quick Pick menu, and choosing **Cancel** runs nothing.